The `/plugin marketplace add` command registers the Claude for Legal marketplace in Claude Code, the version of Claude that runs in a terminal. Following Anthropic's QUICKSTART.md, the user types `/plugin marketplace add ` with a space at the end, drags the unzipped `claude-for-legal` folder onto the terminal window so that the path fills in, and presses Enter. Entering the folder's full path by hand works as well:

```
/plugin marketplace add /Users/you/Desktop/claude-for-legal
```